**Decision guide: connecting shutdown signals to your self-hosted worker**

A self-hosted worker for Claude Managed Agents (beta) runs agent sessions on your own host. It exits cleanly only if SIGTERM and SIGINT cancel it, and the work needed for that depends on how it runs.

**Are you running the `ant` CLI worker?** Add nothing. Both signals are handled by the CLI, which cancels any running tool call, reports an error result for it, and marks the work item `stopped`.

**Is it an SDK worker in a process of its own?** Write a signal handler and cancel the worker from it. The SDK's `EnvironmentWorker` registers no handlers for either signal.

**Is it an SDK worker embedded in a webhook server?** Use the shutdown hook that the server provides and cancel the worker there. The signals belong to the server, and the worker must not take them over.

Once cancellation is connected, choose the grace period. Send SIGTERM and delay any hard kill long enough for the worker to end an in-flight tool call and upload changed files to a memory store. Docker's default gap between the stop signal and SIGKILL is 10 seconds, so raise it:

| Setup | Setting |
| --- | --- |
| `docker run`, Python SDK worker | `--stop-timeout 210` |
| `docker run`, other workers | `--stop-timeout 60` |
| An orchestrator | Termination grace period of 210 seconds for Python, otherwise 60 |